**Uninstalling on a MacBook**

A freelance designer uses Outlook on her Mac and wants to take out the Claude button she added last month. A colleague on Windows told her to look for All Apps and Manage your apps, but those steps are for a different Outlook client.

Where Claude for Outlook, the add-in that brings Claude into Outlook, is removed depends on the client. For Outlook on Mac, the removal happens in a web browser. She opens the Add-Ins for Outlook dialog at this address:

```
https://aka.ms/olksideload
```

In that dialog she removes Claude. The route through More Apps or All Apps, Add apps, and Manage your apps is for Outlook on the web and Outlook on Windows. If the dialog gives her no option to remove Claude, an administrator manages the add-in and has to be asked to remove it.